**All ten checks passed on the JWT from Claude Managed Agents. Can I just hand back the general-purpose token that works across all our APIs?**

No, the token has to be narrower than that. The JWT is a workload authorization grant (a beta feature, available by request), which Anthropic signs to identify an agent and its organization. Once the grant clears every check, your OAuth authorization server returns a bearer access token whose audience is limited to the `resource` value in the token request. That parameter holds the value from your protected resource metadata. If the request contained `resource=https%3A%2F%2Fmcp.example.com%2Fmcp`, the token's audience is `https://mcp.example.com/mcp`, and your other APIs are not part of it.